**Pointing an agent at content already inside the sandbox**

Some files and folders are in the sandbox from the start, so a Managed Agents session (beta) on Amazon Bedrock only needs to refer to them. Such a reference requires the agent to have the `read` tool enabled. The session object lists it under `resources` with the absolute location in `path`, an `is_output` boolean, an `id`, the timestamps `created_at` and `updated_at`, and the `description` and `instructions` fields, which are null when no value was given. Its `type` is `"sandbox_path"`, and its schema is `BetaManagedAgentsSandboxPathResource`.